The Activity Feed, the Compliance API's record of organization-wide activity events, stops recording new activity while the Compliance API is off. Events recorded before the shutoff aren't deleted. Once the organization turns the Compliance API back on, the Activity Feed resumes recording from that point. The result is an intact earlier history, then a gap for the off period that can't be recovered, then new events.